**Our deploy pipeline spins up a throwaway Claude Managed Agents session as a smoke test for our MCP integrations. Green means they're healthy, yes?**

That smoke test proves less than you think. In Claude Managed Agents (beta), creating a session validates neither connectivity to the agent's Model Context Protocol (MCP) servers nor their credentials. A server can be offline, or can turn down the credential from your vault, and the session will still start and accept interaction. The trouble shows up afterward as a `session.error` event naming the server, so have the pipeline watch for that event. Creation does still fail in two MCP cases: a declared server's host isn't allowed under `limited` networking (a 400 error), or your organization has turned off the MCP connector.